**Worked Example: Reviewing a Vendor, Then Requesting a Change**

Suppose an operations manager has a vendor's proposal to assess and, afterwards, a change to put forward for approval. She decides to use the Operations plugin from Anthropic's anthropics/knowledge-work-plugins repository.

Installation takes two commands, run in this order:

```bash
claude plugin marketplace add anthropics/knowledge-work-plugins
claude plugin install operations@knowledge-work-plugins
```

She could now personalize the plugin by creating a local settings file, `operations/.claude/settings.local.json`. Its template has six keys: `company`, `team`, `reportingCadence`, `approvalChain`, `complianceFrameworks` and `fiscalYearStart`. In the template, `approvalChain` is set to `["Manager", "Director", "VP"]` and `reportingCadence` to `"weekly"`. She skips the file for now, which is workable because the plugin asks for unconfigured information interactively.

Her first task starts with a slash command, an explicit workflow that the user invokes:

```
/vendor-review
```

This command accepts a vendor name, contract details or an uploaded proposal, so she uploads the proposal. What comes back is a structured evaluation with cost analysis, risk flags and a recommendation. The command's scope also includes risk assessment, a contract summary and a renewal recommendation.

Next she prepares the change:

```
/change-request
```

Her only required input is a description of the change. From it, the plugin builds a change management request, which covers impact analysis, a rollback plan and approval routing. She ends up with four pieces ready for approval: an impact analysis, a risk assessment, a rollback plan and a communication template.